**`error_code` in a message thread error body**

`error_code` sits inside `error.details` in the errors that Claude API message threads (beta) return:

```json
{
  "type": "error",
  "error": {
    "type": "invalid_request_error",
    "message": "thread: a maximum of 4 blocks with cache_control may be provided when `thread` is set. Found 5.",
    "details": {
      "error_code": "thread_unsupported_request",
      "unsupported": ["cache_control"]
    }
  },
  "request_id": "req_011CSHoEeqs5C35K2UUqR7Fy"
}
```

Some 400 responses have no such code. A continue request (a later turn on the thread) gets one of these if it omits `previous_message_id` or if it includes `system` or `tools`.